Claude Duet, Anthropic's proactive agent for work, uses the same plan limits as Claude and Claude Code. How much a given piece of work consumes depends on its complexity. Anthropic noted in its December 10, 2026 announcement that more complex tasks, with building a financial model as the example, can use more than a typical conversation does.